**Can a cleanup script stay where it is?**

A data pipeline company runs a nightly housekeeping script inside a `limited` cloud sandbox. It lists old sessions, archives unused agents and deletes stale environments. The developer wants to know whether it needs relocating.

When the key belongs to the session's organization, the sandbox errors of Claude Managed Agents (beta, header `managed-agents-2026-04-01`) do not affect requests that:

- Read or archive agents, sessions, environments or deployments
- Delete sessions or environments
- Read or delete session resources
- Read, archive or delete vaults or vault credentials

All three housekeeping steps are covered, provided the key has that ownership; another organization's key gets 403 on them once the staged errors arrive from December 14, 2026. One caution applies: removing a vault or credential from the sandbox to replace it is risky, since creating the replacement can fail with any key.